Belinda Neal, Managing Director, Financial Services at Anthropic, said in August 2026 that "Financial services requires AI that people can trust in complex, demanding environments." Speaking about Anthropic's partnership with the investment firm Millennium on a digital risk analyst, she added that the work with Millennium's risk teams will show how AI can inform the analysis its risk managers make every day.